Where does a tool's definition go when tool search discovers it partway through a Claude API conversation? It is appended inline to the conversation history, in a `tool_reference` block, and it doesn't enter the system-prompt prefix. Since the prefix stays untouched, the discovery doesn't break prompt caching. Tools that load this way are called deferred tools, and the setting that makes a tool deferred is `defer_loading`.